**Passing input to a Managed Agents session on Amazon Bedrock**

An application that needs to hand input to a Managed Agents session on Amazon Bedrock puts it in an array named `events` in the request body. One request can carry 1000 events at most, and their position in the array sets the order in which they take effect. The target session's ID goes in the URL as `session_id`, and two headers, `anthropic-version` and `anthropic-beta`, may be added but are not required. The operation is the beta Send Events endpoint:

```
POST /anthropic/v1/sessions/{session_id}/events
```